**Why a Claude chat shows no skills from an MCP server**

A message box that asks you to pick **Chat** or **Cowork** is a sign that the account isn't on the unified Claude experience, where chat and Cowork are combined, and such chats load no skills from MCP servers. The model picker matters too: the chat needs a supported model, and choosing **Auto** stops skills from loading in most chats. An organization-level compliance setting, HIPAA for example, has the same effect. Each of these is an exclusion from Skills over MCP.